# Case study: moving the check ahead of the edit in an Agent Skill

Consider a hypothetical Agent Skill that copies values from a spreadsheet into 50 fields of a PDF form. Its first version has Claude analyze the form and apply the updates directly.

**The weakness.** Complex, open-ended tasks leave room for mistakes, and this design has no point at which to catch them early. Claude might target a field that the form lacks, assign values that conflict, overlook a required field, or apply an update incorrectly.

**The revision.** The author adopts plan-validate-execute, a pattern in which Claude writes a structured plan and a script validates it before execution. The plan is an intermediate file named `changes.json`, and the workflow grows to five stages:

1. Analyze
2. Create plan file
3. Validate plan
4. Execute
5. Verify

**What stages 2 and 3 provide.** Problems now surface before changes are applied. If validation fails, Claude edits `changes.json` and tries again, and the original PDF and spreadsheet are not touched during these rounds. That is the sense in which planning is reversible. The verdict also comes from a script, which makes the plan machine-verifiable through an objective check. Error messages from the script point to specific problems, which keeps debugging clear.

**Where else the pattern belongs.** A 50-field update qualifies because it is a batch operation. Three other situations call for the same verifiable intermediate output: destructive changes, complex validation rules, and high-stakes operations. An author whose Skill matches any of the four should insert a plan file and a validation script between analysis and execution.